**Q: I've done plenty of C++, but I can't tell where in the Zoom Windows Meeting SDK headers to look when I want to add one particular feature. Is there a routine for that?**

The zoom-meeting-sdk-windows skill, from the partner-built Zoom plugin in Anthropic's knowledge-work-plugins repository, gives one. After reading its SDK Architecture Pattern document, look in two places:

```
SDK/x64/h/meeting_service_interface.h
SDK/x64/h/meeting_service_components/
```

Find the feature's controller in `meeting_service_interface.h`. Then find the feature's header in the `meeting_service_components/` directory. With both located, follow the skill's universal pattern: Get controller → Implement listener → Use methods. The skill says every SDK feature works this same way, so the routine carries over from one feature to the next.